Fetching the next page of Workspace members from the Claude API needs a value for the `after_id` cursor, and the previous response supplies one. Each List Workspace Members response (`GET /v1/organizations/workspaces/{workspace_id}/members`) reports the final ID of its `data` array in a top-level field, which may be null. That field is `last_id`, and sending its value as `after_id` moves the listing forward by one page.